# How to Fix Agent Desk Error `30308` in Zoom CoBrowse

**When this applies:** the Zoom-hosted agent desk, where an agent enters a PIN to join a customer's Zoom CoBrowse session, displays `Cobrowse code not found` together with error code `30308`. The code means that the pincode is not found.

The steps below come from the troubleshooting guide in the cobrowse-sdk skill of the Zoom plugin, a partner-built Claude plugin in the anthropics/knowledge-work-plugins GitHub repository.

1. **Check the customer session.** Before the agent joins, make sure that the customer's session is active and has not expired.
2. **Check which PIN is being entered.** The Zoom CoBrowse SDK emits the PIN through an event named `pincode_updated`. Use the latest value that this event has emitted.
3. **Check how your app stores state.** This step matters if the app restarts or uses in-memory state. In that situation there are two options: persist the mapping between session and PIN, or avoid strict local PIN gating for desk launch, that is, avoid making the launch of the desk depend strictly on a locally held PIN check.
4. **Try again with a new PIN.** Have the customer start a new session, then have the agent re-enter the fresh PIN from that newly started session.

Steps 1, 2 and 4 are listed without any condition attached, while step 3 is tied to apps that restart or hold their state in memory.